Paying a premium to store tokens and a small fee to reuse them describes how prompt caching is billed on Claude Opus 4.6. Measured against the $5 base price for a million input tokens, the premium is $1.25 for the 5-minute option ($6.25 in total) and $5 for the 1-hour option ($10 in total). Those two charges are the cache writes. The small fee, $0.50 per million tokens on this model, is the cache read.